A lesson on a topic, then a "Try It Out" lesson on that topic: this pairing repeats four times in one Claude Academy course. It appears first for Next Token Prediction, then for Knowledge, then for Working Memory, and last for Steerability, which gives eight lessons across four core sections. Someone searching for "Try It Out: Working Memory" or "Try It Out: Next Token Prediction" will find them in the course named "AI Capabilities and Limitations".